# How to clear the request errors when moving from Claude Haiku 4.5 to Claude Haiku 5.5

Four request patterns carried over from Claude Haiku 4.5 can produce errors on Claude Haiku 5.5 through the Claude API. Work through them before sending traffic to the new model.

1. **Remove manual extended thinking.** This is the mode in which the request sets a thinking budget with `budget_tokens`. Claude Haiku 5.5 returns an error for it. Use adaptive thinking in its place, where the model determines when and how much to think. Adaptive thinking is already on by default.

2. **Delete sampling parameters.** Leave `temperature`, `top_p`, and `top_k` out of the request, because sampling parameters can return an error on Claude Haiku 5.5.

3. **Drop assistant prefill.** A prefill is an assistant message placed last in `messages` so that the model continues from it. Claude Haiku 5.5 answers such a request with an error. Make the final entry in `messages` a user turn.

4. **Update the computer tool version.** The `computer_20250124` tool returns an error on Claude Haiku 5.5. Its replacement is `computer_toolset_20260801`. On Amazon Bedrock, `computer_20251124` works as well.

| Found in the old request | Change for Claude Haiku 5.5 |
| --- | --- |
| `budget_tokens` | Use adaptive thinking |
| `temperature`, `top_p`, `top_k` | Omit them |
| Assistant turn at the end of `messages` | End with a user turn |
| `computer_20250124` | Use `computer_toolset_20260801` |

One tool change needs no migration work: the browser use tool is new with Claude Haiku 5.5 compared with Claude Haiku 4.5, and existing code does not have to change because of it.